A financial planning analyst raises next year's sales assumption, and the marketing cost line does not move. Someone typed a number over the formula.

The formula integrity check in the 3-statement-model skill addresses this fault. The skill sits in the model-builder plugin of Anthropic's financial-services repository, and the check has three requirements:

- Cost of goods sold (COGS), sales and marketing (S&M), general and administrative (G&A), research and development (R&D) and stock-based compensation (SBC) are driven by percent of revenue, with no hardcodes.
- Formulas are consistent across projection years.
- No #REF!, #DIV/0! or #VALUE! errors appear.

A hardcode is a fixed number in place of a formula. The skill's reason for barring them from projections is that the model must flex when assumptions change, and "Hardcodes break every downstream integrity check silently."